**Q: I added `CLAUDE_STREAM_IDLE_TIMEOUT_MS` to a policy in `gateway.yaml` and saved it, but Claude Code turns still fail after long thinking. Doesn't the Claude apps gateway pick up edits on its own?**

Saving the file isn't enough, because two restarts are needed, in this order:

1. Restart the Claude apps gateway so that it reads the edited `gateway.yaml`. The gateway reads that file at boot.
2. Have developers restart Claude Code so that they receive the new value.

If failures continue after both restarts, check that the `env` entry is in each policy that delivers settings to the affected developers, and that the value covers your longest thinking pause.